**So the conclusion on a sox-testing workpaper is just effective or not effective, right?**

There are five options, not two. The workpaper template in the sox-testing skill, from the Finance & Accounting plugin in Anthropic's anthropics/knowledge-work-plugins repository, offers these checkboxes:

- **Effective:** the control operated effectively with no exceptions.
- **Effective with exceptions:** the control operated effectively, and the exceptions are isolated.
- **Deficiency:** the control did not operate effectively.
- **Significant Deficiency:** the deficiency is "more than inconsequential."
- **Material Weakness:** there is a reasonable possibility of a material misstatement not being prevented or detected.

A control can therefore have isolated exceptions and still be concluded effective. The skill does not give audit advice, so qualified financial professionals should review the assessment before it enters audit documentation.